# Worked example: readying a plugin for WordPress.org with WP Repo Standard

Suppose a developer has a WordPress plugin and wants it in the WordPress.org plugin directory. The developer has added WP Repo Standard, a plugin from the Claude marketplace. Of its four components (adopt, assets, new and submit), two concern the directory, and this example uses both as the plugin's listing describes them.

**The directory images.** The developer's `readme.txt` has captions for screenshots, and the plugin needs pictures to go with them. The assets component does this work. Using a local site and headless Chrome (Chrome running with no visible window), it makes the plugin's directory images in `.wordpress-org/`. Three kinds of image are covered: the icon, the banner and the screenshots that match the captions in `readme.txt`. If images are already there, assets can refresh them.

**The review.** To prepare the plugin itself, the developer runs the submit command:

```
/wp-repo-standard:submit
```

Submit audits three things against what reviewers flag: the code, the readme and the package. Its job extends past preparation, since the listing says it also sees the project through review.

**If the project were a theme.** Submit covers that case as well, because it prepares a WordPress plugin or theme for the WordPress.org plugin or theme directory. The assets component is described for a WordPress plugin's directory images.